# Mapping a Claude Fable 5.2 migration onto the layers of a desktop automation agent

An agent that operates software through the Messages API usually has a transport layer, a tool layer, a vision layer and a control loop. For an agent written against Claude Opus 4.1, each layer has work to do before it calls Claude Fable 5.2.

The amount of work follows from how Anthropic stacks the steps. There are four groups, labeled Claude Opus 4.7, 4.6, 4.5 and 4.1 "or earlier", and a project applies every group containing its model. Claude Opus 4.1 falls in all four, while Claude Opus 4.8 falls in none. The layers below draw on the 4.1 and 4.6 groups and aren't the full list.

**Transport.** Two beta headers are removed: `token-efficient-tools-2025-02-19` and `output-128k-2025-02-19`.

**Tools.** The computer use, code execution and text editor tools each move to their latest version. The editor is declared under the name `str_replace_based_edit_tool`, and code that uses its `undo_edit` command is deleted. Any dispatcher that matches a tool call's string parameters exactly must tolerate trailing newlines.

**Vision.** Images have a higher resolution and token cost than on Claude Opus 4.6 or earlier, so the budget for an agent that sends screenshots has to allow for that. Code that rescales coordinates needs updating.

**Control loop.** A stop reason reports why a response ended. The loop gains handling for `refusal` and for `model_context_window_exceeded`.

**Prompts.** The instructions that drive the agent were written for a much older model, and they should be checked against Anthropic's prompting best practices.